A master's student believes her project is important, but when asked how important, she can offer only a feeling. The Optimization Function Selection skill in Anthropic's bio-research plugin has Claude build a self-assessment into page 1 of its Impact Assessment Document. Each of the two evaluation axes is scored Low, Medium or High, and each score is backed by evidence (specific reasons), examples (comparable projects or benchmarks) and PubMed support (key papers that inform the assessment). An overall check then asks three yes-or-no questions: whether the project scores on at least one axis, whether the justification is strong, and whether it aligns with her values. Finally, a two-axis plot marks her project with a star, with reference projects plotted for context. The skill treats scoring LOW on both axes as a warning sign.